A small publisher has Claude translate novels chapter by chapter. Chapter lengths vary wildly, so the developer keeps a sizing step that measures each input and subtracts it from the model's limit to decide how long a reply to request. The arithmetic is fragile and sometimes asks for less than the translation needs.

On September 29, 2025, the Claude API introduced a stop reason, the value that reports why a response ended, aimed at this calculation:

```
model_context_window_exceeded
```

With it, a developer could request the maximum possible tokens without calculating the input size first. The translation pipeline can drop its sizing step, ask for the maximum, and check each response's stop reason for `model_context_window_exceeded` to learn whether a chapter ran into the context window.